**Q: Does a Managed Agents session have to finish its turn before it can get a second opinion from the advisor model? And how would I see what it said?**

It doesn't have to wait. When an agent in Claude Managed Agents has an advisor enabled, the session's primary thread can consult the advisor model mid-turn, while the work is still under way. The advisor is turned on with this beta setting in the agent's `multiagent` block:

```
"advisor": {"type": "enabled", "model": ...}
```

To see the guidance, read the session's event stream, where the advice is delivered as thread events. Don't look for `advisor_tool_result` blocks, because that format belongs to Messages API responses.